**Architecture decision record: who owns agent content**

**Context.** We manage a Claude Managed Agents support agent with the Anthropic Terraform provider. It uses a skill (a published folder of files) and memory documents. Both can be changed by something other than Terraform.

**Decision 1: the repository owns the skill.**

```hcl
resource "anthropic_skill" "tone" {
  file {
    path   = "tone-guide/SKILL.md"
    source = "skills/tone-guide/SKILL.md"
  }
  file {
    path    = "tone-guide/greetings.txt"
    content = "Open with the customer's name."
  }
}
```

Each `file` block has a `path` and exactly one of `source` (a disk file, which can be binary) or `content` (inline text). All paths begin with one top-level folder, `SKILL.md` sits directly in it, and the folder name `tone-guide` must equal the frontmatter `name`.

**Decision 2: agents own their notes.** Agents edit memory documents during sessions, and a configuration that manages the same content can overwrite those edits. Agent-owned `anthropic_beta_memory` resources therefore include:

```hcl
lifecycle {
  ignore_changes = [content]
}
```

**Consequences.**

- Editing a skill file publishes a new version on apply, visible in `latest_version_id`.
- A version published by hand triggers a "Skill changed outside Terraform" warning. The plan can't show the file differences, and the next apply publishes our declared files as a newer version. Anyone with a manual fix must copy it into the repository.
- We treat `display_name` and the `SKILL.md` `name` as fixed. Changing either replaces the skill and deletes all of its versions, and deletion protection has to be turned off beforehand.